**`f"{JOURNAL_PATH}.tmp"`: the staging file for journal updates**

`f"{JOURNAL_PATH}.tmp"` names the temporary file that receives each update to the journal, the JSON record of subagent results in Anthropic's Python orchestration mode example for the Claude API. While holding `_journal_lock`, a `threading.Lock`, the `journaled` helper re-reads the journal, inserts the new entry and serializes everything to this path with `json.dump`. It then calls `os.replace`, atomic on POSIX and Windows alike, to move the staging file over the real one.

```python
with _journal_lock:
    journal = _load_journal()
    journal[key] = result
    temp = f"{JOURNAL_PATH}.tmp"
    with open(temp, "w") as file:
        json.dump(journal, file)
    os.replace(temp, JOURNAL_PATH)
```